**Q: `profile_grant_outdated` from srt's `initialize()` on Windows. What triggers it, and how do I clear it?**

Anthropic Sandbox Runtime's Windows support (alpha) raises that error only when a profile grant is recorded but cannot be relied on. The profile grant is the on-disk read access that sandboxed commands have to your per-user tool directories. The causes are that its run did not finish, that a release with a different list of readable and excluded paths made it, that it was made for another profile directory, or that its record is unreadable or lacks its list of exclusions. A mismatched list matters because a path excluded since then would otherwise stay readable. Fix it by running `grantWindowsProfileRead()` or `windows-install` again, or call `forgetWindowsProfileRead()` to go without the grant.